Noor's hobby server fetches storm warnings from the National Weather Service. She is deciding what her Rust tool should hand back when that outside service cannot be reached, and her first draft returned an `Err`.

The Model Context Protocol (MCP) weather tutorial for the `rmcp` crate takes another route in `get_alerts`. A failed upstream request becomes a tool error result, built with `CallToolResult::error` and wrapped in `Ok`, instead of an `Err(ErrorData)`:

```rust
let Ok(data) = make_nws_request::<AlertsResponse>(&url).await else {
    return Ok(CallToolResult::error(vec![ContentBlock::text(format!(
        "Unable to fetch alerts for {state}."
    ))]));
};
```

Here `make_nws_request` is the tutorial's HTTP helper and `AlertsResponse` is the type it deserializes. If the request for CA fails, the result's text reads "Unable to fetch alerts for CA." The tutorial does use `Err(ErrorData)` elsewhere, for a failure to serialize structured content.